`has_more` and `next_page` are the response fields that mark the end of pagination on Claude Platform Compliance API endpoints that use the opaque `page` token. On the directory and project endpoints, such as users, groups, and projects, stop when `has_more` is `false`. The session endpoints do not return `has_more` at all, so for them the stopping condition is a `next_page` of `null`. Before that point, send each `next_page` value back as `page`.